A research assistant in a biology lab approved a server's skill in Claude Code last week. Today she gets an approval request for what looks like the same skill, and she wonders whether her earlier answer was lost.

She runs Claude Code in a mode that is neither auto mode nor bypass mode, and the approval rules of Skills over MCP apply there. Skills over MCP is the beta feature that lets an MCP server deliver skills alongside its tools. In modes other than auto mode (the default) and bypass mode, a server's skill needs approval before it first loads, and it needs approval again for a new version. A server can change its skills at any time, so a second request is expected when the server has released a new version.